`.allowPackageManagers(true)` and `.allowMcpServers(true)` are builder methods of `BetaLimitedNetworkParams` in the Anthropic Java SDK. That class configures limited networking for a Claude Managed Agents (beta) cloud environment. The first method permits package managers, and the second permits MCP servers. The finished object goes into `.networking(...)` of the environment's `BetaCloudConfigParams`.

```java
import com.anthropic.models.beta.environments.BetaLimitedNetworkParams;

var networking = BetaLimitedNetworkParams.builder()
    .allowPackageManagers(true)
    .allowMcpServers(true)
    .build();
```